Two different questions can be asked about a text file in a Claude Managed Agents memory store, a public beta feature: what it says now, and how it got there. The present content comes from `memories.retrieve`, which always answers with the latest state. Past states are kept as immutable snapshots called memory versions, and reaching them takes the `client.beta.memory_stores.memory_versions.*` methods. In the Python SDK:

```python
# now
mem = client.beta.memory_stores.memories.retrieve(memory_id, memory_store_id=store.id)

# history
for v in client.beta.memory_stores.memory_versions.list(store.id, memory_id=mem.id):
    print(f"{v.id}: {v.operation}")
```